Giorgos keeps his development setup in configuration files so that he can rebuild a laptop quickly. He wants Claude Code to stop rerunning failed shell commands outside the Bash sandbox, and he wants that written in a file, not picked from a menu.

The behavior he wants is strict sandbox mode, which keeps Claude's retries inside the sandbox. In a settings file, it is controlled by `sandbox.allowUnsandboxedCommands`. He sets it to `false` in `~/.claude/settings.json`, alongside the setting that turns sandboxing on:

```json
{
  "sandbox": {
    "enabled": true,
    "allowUnsandboxedCommands": false
  }
}
```

With this in place, unsandboxed retries are off. It isn't a complete lock, though: commands matching `sandbox.excludedCommands` and commands Giorgos types after `!` can still run outside the sandbox. The interactive route is **Strict sandbox mode** on the **Overrides** tab of `/sandbox`.